# Questions and Answers: The `ticket-analyzer` Agent Prompt

`ticket-analyzer` is the sample agent in the `engineering-workflow` template, which the create-cowork-plugin skill provides in Anthropic's knowledge-work-plugins repository.

**How does the file show when the agent should be used?**
Its `description` field embeds `<example>` blocks, each made of a `Context:` line, a `user:` message, an `assistant:` reply and a `<commentary>` giving the reason the agent fits. The second block reads:

```markdown
<example>
Context: User has a large backlog
user: "Prioritize my backlog for next sprint"
assistant: "Let me analyze the backlog using the ticket-analyzer agent to recommend priorities."
<commentary>
Backlog prioritization is a multi-step autonomous task well-suited for the agent.
</commentary>
</example>
```

The first block concerns sprint planning, and its commentary says ticket triage requires systematic analysis across multiple dimensions.

**What role does the prompt assign?**
Claude is addressed as a ticket analysis specialist with four core responsibilities: sorting tickets by type, estimating relative effort, identifying dependencies between tickets and recommending priority ordering.

**Which labels does it use?**
The types are bug, feature, tech debt and improvement. Relative effort is sized as S, M, L or XL.

**In what order is the work done?**
The five-step process begins with reading all ticket descriptions. Categorizing each ticket by type comes next, then estimating effort based on scope, then mapping dependencies. The last step is ranking.

**What decides the ranking?**
The prompt tells Claude to rank by impact-to-effort ratio.

**What form does the result take?**
The specified output is a table whose columns are Ticket, Type, Effort, Dependencies and Priority, with a brief rationale for the top 5 priorities after it.